**Q: Once a Claude apps gateway image is deployed from ECR with the AWS Terraform example, nobody can push different contents under the same tag, right?**

Correct. The ECR repository that the Claude apps gateway AWS Terraform module (`examples/gateway/aws/terraform` in anthropics/claude-code) creates uses immutable tags, and images are scanned on push. A tag that is already deployed can therefore never be silently re-pointed at different bytes; new image contents need a new tag. The module's README adds one recommendation for production: also limit push rights on the repository to your CI or image-promotion pipeline, rather than letting operator credentials push to it.